**Does Anthropic's build-connector skill really prefer a dull integration over a smarter one?**

It does, when the smarter one is likely to break. The build-connector skill in the Small Business plugin lists "choosing clever over boring" as a gotcha, and its reasoning starts from who has to live with the result: "The owner cannot debug anything." A small business owner left with a broken integration has no way to fix it. From that, the skill concludes that "A clever integration that breaks in November is worse than a dull one that never does." Claude is therefore meant to weigh how long an integration will keep working above how ingenious it is.